**Fable 5.2 silent mid-run. Where do I inject a nudge, and what should it say?**

Append it after the latest tool results as a turn-scoped system message, which is a system message that applies to one turn. On Claude Fable 5.2, you scope it with `clear_at: "next_user_message"`. That setting is in beta and needs the `mid-conversation-system-clear-at-2026-08-21` header. Anthropic suggests this wording:

```text
The user hasn't heard from you in a while: say in a few words what you're doing, then continue.
```

Send it once several tool-calling steps in a row have given the user nothing to read. The technique works only where your platform supports mid-conversation system messages, meaning system messages added partway through a conversation, so confirm that support first.